When an async Python application wants better concurrency on its Claude API calls, it can change the HTTP backend of the Anthropic Python SDK. Out of the box the SDK uses `httpx2`, and the alternative is `aiohttp`, added like this:

```bash
pip install "anthropic[aiohttp]"
```

The backend is selected by opening `AsyncAnthropic` in an `async with` block and giving it a `DefaultAioHttpClient`.

```python
from anthropic import AsyncAnthropic, DefaultAioHttpClient


async def main() -> None:
    async with AsyncAnthropic(http_client=DefaultAioHttpClient()) as client:
        ...
```